A freelance media buyer named Tomás uploaded a creator's dim, slightly grainy selfie and a product photo, then asked for a vertical frame combining them. The face that came back was recognizably hers, yet the picture looked glossy and artificial.

The avatar reference in the QuickDesign skill, from the quickdesign plugin in anthropics/claude-plugins-community, explains this result. It calls a prompt like the following compose-style:

```
Compose a vertical 9:16 UGC selfie frame using two references...
```

UGC means user-generated content, the look of a real creator's own post. According to the reference, compose-style wording makes `nano-banana-2` / Gemini Flash Image render a fresh image inspired by the references instead of changing the uploaded photo. The person's identity is preserved, but the original lighting, grain and lo-fi authenticity are gone, and the output feels polished and synthetic. The reference's alternative is an edit-style prompt that opens with "Edit @Image1", where `@Image1` is the selfie.